**Q: I removed a model from one of our seat tiers in Claude for Government, but staff tell me it's still in their Claude Desktop list. Did my change fail to save?**

Seeing it in the list doesn't mean the change failed. Editing a seat tier's **Allowed models** changes access straight away, while each member's model picker updates only when they next start Claude Desktop. In between, the removed model can still be listed even though it no longer works, and members may see **Access denied** or a message that a model isn't available to them.

After any removal, tell the affected members to fully quit Claude Desktop, reopen it, and choose another model from the refreshed picker.